A board-game rules assistant is being retired, and its developer has drafted a teardown checklist that begins with detaching the workspace's storage. One request from Anthropic to investigate flagged messages is still unanswered.

The checklist needs reordering. In Enterprise Frontier Safeguards (beta) on Claude Platform, that request is a Safety Case, and the team's response file goes into the Case bucket, which holds Safety Case and Transcript files. If the workspace's Case bucket or safety data bucket is changed or removed first, Anthropic might never read the response. The order that works is:

1. Respond to each of the workspace's open Safety Cases.
2. Wait for them to close, which shows as `status.type` set to `closed` in each Safety Case file.
3. Change or remove the bucket.

Uploading the response isn't enough to move on, because step 2 has to finish too.